**Troubleshooting: Send Events succeeded on Amazon Bedrock, but the sandbox never started**

*Applies to:* the beta Managed Agents endpoint `POST /anthropic/v1/sessions/{session_id}/events` on Amazon Bedrock, which takes an ordered `events` array (1000 events maximum), the `session_id` in the path, and optional `anthropic-version` and `anthropic-beta` headers.

*Symptom:* Your request returned success, yet the session has no running sandbox.

*Check what the request held.* A request containing nothing but `user.interrupt` events makes no attempt to start a sandbox. Any other request tries to start one when none is running.

*Check the session's resources.* The behavior depends on whether S3 is involved.

- With an `s3_mount` or `s3_object` resource, Send Events returns without waiting for the sandbox. A sandbox that fails to start does not make the request fail, so success here is expected and tells you nothing about the sandbox.
- With no S3 resource and no S3 skills folder, the request can wait for the sandbox, and a sandbox that does not start can cause the request itself to fail.

*Find the cause.* In a session that has an `s3_mount` or `s3_object` resource, look at its `session.error` events. They report a mount that failed, a copy that failed, or a `working_directory` that cannot be created. Those are not the only possibilities, because the events can report other causes too, so read each one instead of assuming that it is about S3.

*Do not resend.* In that same kind of session, the messages that the session accepted are kept even though the sandbox did not start. Leave them as they are and do not post them a second time.